The lead engineer of a small studio maintains a Windows broadcasting tool written entirely in C++. He wants to add Zoom video sessions and cares most about how fast the video reaches the screen. A teammate has suggested rebuilding the interface in C#.

The decision matrix in the Zoom plugin's UI Integration Guide for Zoom Video SDK Windows, found in Anthropic's knowledge-work-plugins repository, points to Win32 on both counts. When best performance is needed, it recommends Win32 because with the Canvas API the SDK renders directly. For a C++ codebase, it again recommends Win32 because there is no interop overhead: the SDK is native C++, so no wrapper sits in between. In practice the app hands the SDK a window handle:

```cpp
IZoomVideoSDKVideoHelper* videoHelper = m_pZoomSDK->getVideoHelper();
ZoomVideoSDKErrors ret = videoHelper->startVideoCanvasPreview(hwnd);
```